**Decision guide: credentials, state and missing events in Zoom Contact Center**

This guide covers four decisions addressed by the Contact Center runbook of the partner-built Zoom plugin, which Anthropic's knowledge-work-plugins repository hosts.

**Choosing the credential.** The scenario determines what is required.

- If the channel is chat, video or ZVA, supply an `entryId`.
- If the scenario is a scheduled callback or a campaign/web-tag setup, supply an `apiKey`.
- If the project is a Contact Center app in the Zoom client, validate the app credentials and the OAuth setup in Marketplace.

**Choosing how to store state.** One instance of a Contact Center app can be handed several engagement contexts. Persist drafts and workflow state by `engagementId`, the identifier of an engagement. If the workflow involves chat, SMS or email, do not design it as though only a single engagement can be active.

**Investigating silent events.** If events fail to fire when an engagement switches or ends, the runbook's fast decision tree directs attention to the listeners. The two causes it gives are listeners that were not attached early enough and listeners that were removed incorrectly.

**Investigating a failed rejoin.** If rejoin fails on mobile, the same tree names a deep-link/scheme configuration mismatch as the cause to check.